`cma-dispatcher`, which assigns Claude Managed Agents (CMA) sessions to sandbox pods on Kubernetes, is the sole holder of the environment key, the credential it uses to poll the environment's work queue. Sandbox pods never hold that key. The separation also covers credentials pointed back at the dispatcher: the `worker` container inside a sandbox pod holds nothing that `cma-dispatcher` accepts.